**Tool identifiers in `memory_toolset_20261030`**

`memory_toolset_20261030`, the memory toolset in the `anthropic_beta_bedrock_agent` data source of the Anthropic Terraform provider (public beta), defines seven memory tool identifiers. The data source reads a Managed Agents agent on Amazon Bedrock. In the toolset's `configs` list, the String attributes `name` and `type` both draw on this one set of available values: "memory_list", "memory_read", "memory_search", "memory_write", "memory_str_replace", "memory_append" and "memory_delete".

```text
memory_list
memory_read
memory_search
memory_write
memory_str_replace
memory_append
memory_delete
```